A company that services commercial elevators has its own way of writing inspection reports, with house terminology and a fixed order of checks. Its developer pastes the same pages of guidance into every request to Claude. She looked at Anthropic's pre-built Agent Skills in the Claude API, which add specialized expertise to Claude, and found PowerPoint (`pptx`), Excel (`xlsx`), Word (`docx`), and PDF (`pdf`). All four are about file formats, and elevator inspection is a separate body of knowledge.

Custom Skills fit this gap. Besides using the pre-built set, developers can create their own Agent Skills that carry domain-specific expertise, such as this company's reporting method.

The place to start is the Agent Skills Cookbook, which has examples of building custom Skills: https://platform.claude.com/cookbook/skills-notebooks-01-skills-introduction